# Five mistaken beliefs about dynamic workflow runs

Dynamic workflows let an agent in Claude Managed Agents (beta) start a run, which spreads work with many pieces across threads in one session. The following beliefs lead to faulty clients.

**"I can raise the limits in my request."** The limits on threads working at once, threads per run, run lifetime and open runs per session are all set by the server. None is configurable from application code.

**"Sixty-four parallel threads are guaranteed."** A run can have 64 threads working at once today, and at that point it holds off creating another until one finishes. The API makes no promise about the number, so a client should not hard-code it into scheduling logic.

**"My code can give a run a two-hour deadline."** Only the agent can shorten a run's lifetime. The default is 24 hours, and your code has no setting for it.

**"Pausing stops the clock."** A pause, such as the one at the session's budget, might not stop the lifetime from passing. A run left paused overnight and through the next day can outlive its lifetime and end with `result.error.type: "timeout_error"`.

**"Names come back exactly as the agent wrote them."** Run names and phase names are cut to 64 characters, and descriptions are cut to 256. If the agent names two phases "Extract the pricing tables from every supplier catalogue in region north" and the same text ending in "south", the first 64 characters match and the two names become identical. A `system` prompt line asking for short names with the distinguishing word first avoids that.